# Comparison: common commerce agent designs and the commerce-agents reference

The `/review-commerce-agent` command in the commerce-builder plugin for Claude Code sets patterns it may find in an existing agent against those of the `anthropics/commerce-agents` reference. Four of those pairs concern what reaches the model and what the model can change. "The role" below means the shopping agent or the merchant agent.

| Area | Pattern found | Reference pattern | Where it lives |
|---|---|---|---|
| Tools | Thin tools with results passed through | One method per system, typed results, nothing charges | The role's `backend.py`, `tools/registry.py` |
| Third-party text | Read as-is | Sanitized, fenced, capped | `Fence` in `commerce_common/fencing.py`, the role's `fencing.py` |
| Writes | Any id accepted, caps in prompt text | Seen ids, caps and a lock in code; held calls name the gate | The role's `gates.py`, the state model in `types.py` |
| Merchant writes | Applied by the model | Staged, with guardrails, applied on the host's mark | `merchant_agent/changes.py`, `merchant_agent/gates.py` |

Each pair has a skill in the plugin that explains it. The tools pattern belongs to commerce-architecture. Third-party text falls under commerce-trust-safety rules 1–4, while write limits fall under rules 5–9 and 16 of the same skill. Merchant changes are the subject of commerce-merchant-operations.

The two write rows differ in scope. The first moves limits out of prompt wording and into code, so a cap is enforced rather than stated. The second is specific to merchant agents: the model does not apply a change itself, and a staged change is applied on the host's mark.

Memory gets similar treatment. An agent that remembers facts without a filter is contrasted with the reference, where remembered facts are schema-validated and go through one write filter in `commerce_common/memory.py` (commerce-trust-safety rules 12–15).